To change the base URL, set a timeout, or supply server-side tools when a Swift app calls Claude through Apple's Foundation Models framework, pass the setting when the model object is created. The matching parameters are `baseURL`, `timeout`, and `serverTools`, and leaving out `baseURL` gives `https://api.anthropic.com`. All three sit beside `name` and `auth` on the initializer of `ClaudeLanguageModel`, the entry point of the beta package Claude for Foundation Models.